The data handling terms of fine-grained tool streaming are tied to the `/v1/messages` endpoint. For that endpoint, the feature is eligible for zero data retention, with restrictions applying to Covered Models, and eligible for HIPAA readiness. Fine-grained tool streaming is the Claude Platform feature that gives the client a tool's input as Claude generates it, leaving out server-side buffering and JSON validation. No other endpoint is listed as applicable for these two statuses.